# How to list product on/off changes with the Claude Compliance API

`GET /v1/compliance/activities` lists activities for the authenticated tenant. The tenant is the caller's parent organization or, for an organization with no parent, the organization itself. The optional `activity_types[]` query parameter narrows the feed to named types, and many organization-setting types start with `org_`.

**1. Pick the types that match the question.**

| Question | Activity types |
|---|---|
| Was the unified Chat and Cowork experience switched? | `org_chat_cowork_unified_enabled`, `org_chat_cowork_unified_disabled` |
| Was Claude Code Desktop switched? | `org_claude_code_desktop_enabled`, `org_claude_code_desktop_disabled` |
| Was Claude Code data sharing switched? | `org_claude_code_data_sharing_enabled`, `org_claude_code_data_sharing_disabled` |
| Was Cowork itself switched? | `org_cowork_enabled`, `org_cowork_disabled` |
| Was the Cowork Agent switched? | `org_cowork_agent_enabled`, `org_cowork_agent_disabled` |

Some settings have a single "updated" type and no pair. `org_cowork_otlp_settings_updated` covers Cowork's OpenTelemetry monitoring export settings. `org_compliance_api_settings_updated` covers the organization's Compliance API settings. `org_connector_domain_guard_updated` records an Enterprise admin changing whether connectors are restricted to verified domains.

**2. Request both halves of a pair.** Asking only for the enabled type hides the moments when the setting was turned off.

```http
GET /v1/compliance/activities?activity_types[]=org_claude_code_desktop_enabled&activity_types[]=org_claude_code_desktop_disabled
```

**3. Leave out `exclude_activity_types[]`.** It cannot be combined with `activity_types[]`.

**4. Page to the end.** A page can hold fewer than `limit` activities while `has_more` is `true`, so continue until `has_more` is `false`.